**My embedded Zoom webinar reports a chat privilege of 1. That's the most open setting, where everybody can chat, isn't it?**

No, 1 means that no one can chat. Chat permissions differ in webinars, and the Zoom Meeting SDK reports the current chat privilege as a number from the chat client:

```javascript
const chatClient = client.getChatClient();
const privilege = chatClient.getPrivilege();
```

The Zoom plugin's Meeting SDK webinars reference lists four values:

| Value | Meaning |
|---|---|
| 1 | No one |
| 2 | Host and panelists only |
| 3 | Everyone publicly |
| 4 | Everyone publicly and privately |

The widest setting is therefore 4, which adds private chat to the public chat with everyone that 3 allows.